Mei is estimating a contract to add Zoom calls to a real estate agency's React Native app, so that agents can talk with buyers inside it. To price the work she wants to know how many functions her JavaScript code would deal with.

The `zoom-meeting-sdk-react-native` skill, in the partner-built Zoom plugin in Anthropic's repository anthropics/knowledge-work-plugins, lists six core APIs from the `@zoom/meetingsdk-react-native` wrapper surface:

```
initSDK(config)
isInitialized()
updateMeetingSetting(config)
joinMeeting(config)
startMeeting(config)
cleanup()
```

Four of them take a `config` argument: `initSDK`, `updateMeetingSetting`, `joinMeeting` and `startMeeting`. The other two, `isInitialized` and `cleanup`, are shown with no arguments. The skill refers readers to `references/wrapper-api.md` for the Wrapper API. Mei's estimate should also include native work, because the skill warns that the native iOS/Android Meeting SDK dependencies must still be configured.